"A field guide to Claude Fable 5" (claude.com, July 6, 2026) calls instructing Claude "a delicate balance." According to its author, writing about Claude Fable 5, instructions that are too specific get followed even when a pivot may be more appropriate. Instructions that are too vague often lead Claude to make choices and assumptions based on industry best practices, which may not fit the task. A user who doesn't account for unknowns, the gaps between the prompt and the work's actual constraints, fails in both ways, the author says.